A real estate research agent looks up listings, school ratings and commute times through repeated tool calls. Its developer added a shortcut: when a lookup returns a messy result, the code alters the thinking setting on the very next Claude API request. The request succeeds, yet the response has no thinking block (the block for Claude's reasoning) and nothing is logged. The change landed inside a tool loop, the run of tool calls and results that is still under way within one turn. When the thinking setting changes during a tool loop, the API can drop thinking for that request and return no error, so error handling won't catch it. The agent should hold the setting steady until the turn finishes and change it between turns, such as when the user sends the next message.